A developer adapting the Claude for Manufacturing plugin for a new site wants to know how a skill decides between reusing an existing page and making one. The plugin's `live-dashboard.md` gives the order. The skill first checks the `## Dashboards` line on the Open work page, where dashboard URLs are stored. It then uses the `Artifact` action `list`, matching the exact title, such as `Fairview: Quality Register`. On the first run it creates the dashboard with an `Artifact` publish that takes the HTML file, the fixed `title` and:

```
capabilities: {db: {}}
```

The skill saves the returned URL to the `## Dashboards` line. Finally it calls `open` on the dashboard, so that the person sees the dashboard and not the Open work page.